**Economic Index plugin: what kinds of results can it return?**

Four kinds of views on Claude usage come out of the Anthropic Economic Index plugin, which queries Anthropic's public dataset measured from Claude conversations. First, it gives worldwide usage patterns. Second, it offers profiles of individual countries and of subregions. Third, it breaks usage down by occupation and by task. Fourth, it produces side-by-side regional comparisons, setting one region's Claude usage next to another's. All of this access is read-only: the plugin fetches data from the index without modifying it.